Amara uses Claude every day to draft emails for her florist shop. After an afternoon spent designing vase inserts, she notices she has used far more of her allowance than a normal day of chatting takes.

That is expected with Claude 3D Builds, the artifact type that turns a description into a 3D model of a physical object. The feature is in beta on Pro, Max, and Ultra plans, and it counts toward the plan's usage limits. A design also consumes more than a typical chat does. On a day when she needs Claude for shop correspondence as well, Amara can plan for design work to take a larger share of her limit than her ordinary conversations.